**`anthropic-version` and `anthropic-beta` on Poll for Work**

Poll for Work (`GET /v1/environments/{environment_id}/work/poll`) is a beta endpoint of the Claude API that long polls a self-hosted sandbox environment's work queue. It accepts two optional headers for versioning: `anthropic-version`, a string, and `anthropic-beta`, an array of `AnthropicBeta` values. Anthropic's example requests for the endpoint send these values:

```
anthropic-version: 2026-10-21
anthropic-beta: managed-agents-2026-04-01
```

The pre-built environment worker in the SDKs and CLI calls the endpoint automatically, so direct calls are not required.